**Troubleshooting Claude Tag when a CRM record is missing**

Claude Tag may fail to find a customer or CRM record that a team expects to be there. The thing to check is whether the CRM is correctly connected to the channel, and there are two steps. First, send this message in the channel:

```
@Claude what can you access from this channel?
```

Then ask the admin to check the CRM connection. Claude sees only the data visible to the login the admin connected.